A consultant doing commercial diligence has notes on a target's customers, its executives, its rivals and pending regulation, and is unsure which notes belong with the business and which with its sector. The ic-memo skill in Anthropic's `anthropics/financial-services` repository divides them between two sections of its investment committee memo format.

Section II, Company Overview, runs 1-2 pages. It covers the business description and products/services, the customer base and go-to-market, competitive positioning, and the management team. Section III, Industry & Market, is 1 page and covers market size and growth, the competitive landscape, secular trends or tailwinds, and the regulatory environment.

The consultant's notes on customers and executives go in section II and those on regulation in section III. Competition appears in both: positioning under the company, landscape under the market.